**What to have ready before writing the linking flow**

Monday's sprint at a catering-quote startup is meant to deliver a feature that lets event venues pay for their own Claude usage. The lead wants a list of blockers so that nobody stalls midweek.

The feature is Linked billing, in beta on the Claude API, and three things must exist first:

1. **An OAuth app set up for Linked billing**, with client authentication, an operator service account (the identity that the back end uses to send requests) and a default workspace.
2. **A test customer**, meaning a second Claude organization of the startup's own that pays Anthropic directly, through invoiced billing or credit that can pay for these requests.
3. **A test user** with the Admin or Billing role there, who approves for it and whose Claude email address is on the app's **Test users** list.